**Claude Code's VS Code tools for terminal commands and open tabs**

Claude Code in VS Code gained new tools in version 2.1.345 (December 10, 2026). They let Claude see your recent terminal commands together with their output, and list your open tabs. Each tool can be controlled with permission rules, which can make it ask first or turn it off.